**Timeline: Quillit's Work with Claude, from Evaluation to Plans**

Quillit is a Civicom product for qualitative market researchers. The stages below follow Anthropic's case study on Quillit.

**Stage 1: Evaluation.** Quillit evaluated extensively before choosing Claude. One reason for the choice was that its clients had strict content analysis requirements, and Anthropic's emphasis on data ethics and governance aligned with them. Another was that Claude's reasoning capabilities and its benchmark performance on multi-task learning proved superior for Quillit's use cases. The case study does not say which model version was evaluated.

**Stage 2: First build.** The team implemented its MVP (minimum viable product) in 3 months.

**Stage 3: Continuing releases.** New features were added every 1-2 months.

**Stage 4: The product as the case study describes it.** Two of the Claude-powered functions work at different scales. Conversation threading lets a researcher explore specific insights. The research overview covers the whole study, giving a bird's-eye view of all research questions and responses across all interviews.

**Stage 5: Plans.** At the time of the case study, Quillit planned to use Claude to streamline the entire research lifecycle. It was exploring two additions, an AI moderator for interviews and PowerPoint generation from Quillit reports. Both were described as under exploration and not as released features. "Our work with Anthropic is just starting," said Jason Deniega, Product Manager at Quillit.